# Code Review: Prompt and Response Handling in a Claude Haiku Summarizer

A developer submitted this Python code, which uses the Anthropic Python library to summarize a web page. Here `client` is an `Anthropic()` client, `MODEL_NAME` is `"claude-haiku-5-5"`, and `page_content` holds the page that the application downloaded earlier.

```python
prompt = f"Summarize: {page_content}"
messages = [{"role": "user", "content": prompt}]
response = client.messages.create(model=MODEL_NAME, max_tokens=2048, messages=messages)
summary = response.content[0].text
```

**Prompt line: suggested change.** The Claude Cookbook recipe for web page summaries arranges the prompt differently. It encloses the page between `<content>` and `</content>` tags and puts the instruction last, after the closing tag. The reviewer proposed matching that layout.

**Messages line: approved.** Page and instruction travel together as a single message with the role `user`, exactly as in the recipe.

**API call: approved.** `client.messages.create` with `model=MODEL_NAME`, `max_tokens=2048` and `messages=messages` is the same call that the recipe makes.

**Last line: must fix.** `response.content[0]` assumes that the first content block is text. A Claude API response may begin with a thinking block, in which case index 0 isn't the summary. Blocks should be picked by their `type` field, keeping those where it equals `"text"`.

The revised version:

```python
prompt = (
    f"<content>{page_content}</content>Please produce a concise summary of the web page content."
)
messages = [{"role": "user", "content": prompt}]
response = client.messages.create(model=MODEL_NAME, max_tokens=2048, messages=messages)
summary = "".join(block.text for block in response.content if block.type == "text")
print(summary)
```

The join collects every text block in order and skips blocks of any other type.